Aisha is writing the back end of a tutoring app and goes looking for an event that fires when a customer disconnects its Claude Console organization. She plans to switch features off on that signal.

With linked billing (beta), in which Anthropic bills linked customers directly, no such signal comes: Anthropic doesn't notify the app when a customer unlinks. Aisha finds out when a customer-paid request for that customer is refused with a 403 error, or from the Link status on the User profiles page in the Claude Console. Neither is the full picture. A 403 can also mean the customer can't be billed for another reason. A Linked status only says that the link exists, and a request can still be refused when the customer is out of credit or has reached a spend limit.